**Finding out which device features a view received**

Before an MCP App view in Claude shows a camera or microphone control, its script can look up what was actually granted. Requested features can be withheld, for example when Claude allows an embedded website's origin for the view. Wait until `app.connect()` has resolved, then list the keys, each of which names one granted feature:

```js
await app.connect();
const features = Object.keys(
  app.getHostCapabilities()?.sandbox?.permissions ?? {}
);
```

On mobile, Claude doesn't report these features through `sandbox.permissions`.